**A morning digest that cannot open a page**

A café owner has a scheduled task in Cowork that summarizes wholesale coffee prices each morning. The instructions say only "check my supplier's price page", with no address, and the task runs in neither Auto nor Skip all approvals mode. After a Claude Desktop update, it no longer fetches the page.

Claude Desktop v4.29.0 (2026-10-27) changed web fetch in Cowork scheduled tasks. Outside Auto and Skip all approvals modes, a fetch needs a URL that is named in the task's instructions, or one found by search or by an earlier fetch. The change did not apply to third-party deployments.

The owner edits the task and writes the address into its instructions:

```text
Fetch https://example.com/wholesale-prices and summarize today's coffee prices.
```